# Briefing for Engineers Reviewing a Trade Study Memo

**Subject:** the decision memo written by the `trade-study-report` skill in the Claude for Manufacturing plugin. A trade study compares design options against weighted criteria, and the memo defends the pick.

**Status of the memo.** The skill "recommends; it does not decide." What arrives is a draft. An engineer reviews it, signs it and defends it in the design review. Nothing in it commits the plant to a design choice, and nothing is written back to any system of record.

**Contents.** The memo, written in Step 6 of the workflow, holds five things:

- the recommendation
- the reasoning behind it
- the sensitivity finding, which comes from varying the criterion weights
- the options that were ruled out, and why
- the residual risks in the recommended option

**Format.** A trade study enters the design record and is defended in review, so it has to match the shape that record expects. Where the plugin's setup skill, `onboarding`, captured the plant's own memo template, the memo uses it. Without one, the format comes from prior trade studies, and failing that from a neutral structure. The skill names whichever was used.

**Where to read it.** Claude is told to print every document the skill produces in the reply, in full. A saved Word or Excel copy may accompany the reply, though never a `.txt` file. A file delivered in place of the reply is not acceptable, on the reasoning that a document existing only on disk "has been neither seen nor checked."